A model-graded eval of a Claude app pays for both the app's calls and the judge's calls, and ignoring the judge can hide as much as half of the spend. A rate fixed inside the runner would also go out of date after switching models. The `/claude-api build-eval` workflow avoids both problems by having the runner record only the ingredients on each `results.jsonl` row: `model` and `usage`, and for judged cases `judge_model` and `judge_usage`. At reporting time, each model is priced against its usage to derive `cost_usd`.